**`response.file_id`? Not there.**

*Python SDK. Skill ran, doc created. Which nesting level holds the IDs?*

They are nested inside the code execution results in `response.content`. For an Agent Skills call on the Claude Messages API, keep the items whose `type` is `"bash_code_execution_tool_result"`. Then confirm that the item's `content` has the type `"bash_code_execution_result"`. That object has its own `content` list of `bash_code_execution_output` blocks, and each of those carries a `file_id`:

```python
ids = []
for item in response.content:
    if item.type == "bash_code_execution_tool_result":
        result = item.content
        if result.type == "bash_code_execution_result":
            for file in result.content:
                ids.append(file.file_id)
```

So the full path is `item.content.content`, and each collected ID can go to the Files API for download.